A finance systems developer at a construction company builds a monthly view of what Claude costs per employee. The company has a seat-based Claude Enterprise plan. Activity numbers look healthy, yet the cost figures she retrieves seem to cover only part of the picture.

Plan type explains the gap. In the Claude Enterprise Analytics API, engagement and adoption data is available on all Enterprise plans, so her activity charts are supported. The cost and usage endpoints, which report per-user and organization-level token usage and cost over time, apply to usage-based Enterprise plans. On seat-based plans they reflect usage credits only.

She should title that panel as usage credits and avoid presenting it as total spending. Those cost and usage report endpoints under `/v1/organizations/analytics/` are also legacy, though still supported, and Anthropic directs new integrations to the Usage and Cost Analytics API.